One scale factor for x and another for y are enough to move a bounding box from Claude's response onto the image you uploaded to the Claude API. Each factor is the original length divided by the resized, unpadded length along that axis. The conversion stays this simple because the top-left origin holds still during processing: image padding is applied solely to the right and bottom edges.